**An agent paused for a reply or a confirmation**

An agent may need a user's next message, or a confirmation for a tool call. A freshly created session that was given no `initial_events` is in a similar position, since it begins by waiting. Claude Managed Agents, in beta, reports all of these cases as `idle`. Code that treats the status as a completion signal can be wrong, because a session also shows `idle` in some cases where a workflow run remains open.